A user who refuses to grant an app permission during Zoom's OAuth flow produces an outcome that the app should handle gracefully, and the error name for it is `access_denied`. A different failure arises when the app asks for a scope that it is not authorized to request: limiting the request to approved scopes resolves it, and Zoom reports it as `invalid_scope`. The Zoom plugin's authentication guide in Anthropic's knowledge-work-plugins repository documents both causes and responses.